**Q: Our admin says the gateway now passes auto mode's server-side checks through. I set `CLAUDE_CODE_AUTO_MODE_SERVER=0` a while back. Can I leave it there for good?**

Remove it. That setting can turn off the server's checks, which vet actions such as shell commands and network requests in Claude Code's auto mode. Once the gateway passes the checks through and you've removed `CLAUDE_CODE_AUTO_MODE_SERVER=0`, new Claude Code sessions use the server's checks again.

It also isn't meant as permanent configuration. `CLAUDE_CODE_AUTO_MODE_SERVER` is a temporary setting and may be removed in a later release. If you never set it, you have nothing to remove for this variable.